A new hire on a sheet-music practice coach follows the onboarding notes, signs in from her terminal, and asks which variable tells Terraform about the sign-in. She also has `ANTHROPIC_API_KEY` in her shell startup file from an earlier prototype.

No variable is needed. Every `ant auth login` makes its profile the active one, and the Anthropic Terraform provider on the Claude API finds the active profile by itself. The old key is the thing to deal with. The provider looks for credentials in a set lookup order, and a variable earlier in that order, such as `ANTHROPIC_API_KEY`, beats a login. She has to unset it, or Terraform uses the prototype's key:

```bash
unset ANTHROPIC_API_KEY
ant auth login
```

Because each login changes the active profile, a later login under another profile name becomes the one that the provider finds.